**Getting help with a troubled Claude Code session**

When the current Claude Code session needs troubleshooting, Claude itself can help. The command for that, introduced on February 3, 2026 in version 2.1.30, is `/debug`. A second change in the release removed queuing for another command: running right away became the behavior of `/model`.